Step 5 of Anthropic's `k12-lesson-plan-creation` skill is titled Output and is carried out in one turn. It has four parts. Part 5a reads the reference files and writes the common JSON file, `lesson.json`. Part 5b makes every document in that same turn. Part 5c closes the turn by asking whether the teacher is satisfied and offering iteration options. Part 5d governs revisions so that, after one change, every document stays in sync.